An in-editor coding assistant needs to handle follow-ups such as "now add a limit" while a stronger model stays on call for design questions. The advisor tool, in beta on the Claude Messages API, lets the executor model writing the code consult an advisor model. Here `claude-sonnet-5` executes and `claude-opus-5-6` advises, using the Python SDK:

```python
client = anthropic.Anthropic()

tools = [{"type": "advisor_20260301", "name": "advisor", "model": "claude-opus-5-6"}]
messages = [{"role": "user", "content": "Write a rate limiter in Go."}]

response = client.beta.messages.create(
    model="claude-sonnet-5",
    max_tokens=16000,
    betas=["advisor-tool-2026-03-01"],
    tools=tools,
    messages=messages,
)

messages.append({"role": "assistant", "content": response.content})
messages.append({"role": "user", "content": "Now make the limit configurable."})

response = client.beta.messages.create(
    model="claude-sonnet-5",
    max_tokens=16000,
    betas=["advisor-tool-2026-03-01"],
    tools=tools,
    messages=messages,
)
```

Between calls, the whole `response.content` is appended as the assistant message, which carries any `advisor_tool_result` blocks forward, followed by the new user message. The second call repeats the first, including the tool definition and beta header.